**Keep the partial answer or begin fresh after a refusal**

A developer at a market research firm, Tomasz, sees a long report stop partway with a refusal. He holds a token that lets a second model take over, and he wonders whether to trim the half-written output to the parts he likes before retrying.

In the beta Claude Messages API (POST `/v1/messages`), that token comes from `stop_details.resumption` with `type: "available_on_other_model"`, and it offers two paths. To continue the turn on the fallback model, Tomasz ends `messages` in all of the complete blocks of the turn. To start the turn again, he sends none of them. The choice is between all of the complete blocks and none.

On either path, the retry sets `model` to a permitted fallback target of the refusing model, omits `fallbacks`, sets `resumption` to `{"type": "enabled", "token": "..."}`, and goes out within 5 minutes of the refusal.